Some organizations sign developers in through more than one OpenID Connect (OIDC) issuer, such as an Okta authorization server for one group and a Microsoft Entra ID tenant for another. Serving both calls for separate instances of the Claude apps gateway. Multiple gateways work as independent deployments, and each reads a config of its own.